**Leave this value alone when editing loop state**

Manual edits to `_state.json`, which stores loop state for eval hill-climbing on a Claude-powered app (`/claude-api hillclimb`), must skip one value. It is set solely by running the eval runner with `--approve-harness`. You will find it next to the list of harness files, `harness_paths`, whose entries look like `eval/run-eval.mjs` and `eval/grade.mjs`. The off-limits field is `harness_sha`.